**Paytm Payment Gateway on the Claude Marketplace**

Paytm Payment Gateway is listed on the Claude marketplace at claude.com/marketplace/plugins/paytm-for-business. It links a merchant's Paytm account to Claude, which gives Claude access to that merchant's payment operations. The listing carries the tagline "Make Claude your Paytm Payments assistant."

Five kinds of work appear in the listing's description: looking up transactions, searching payment links, tracking refunds, reviewing settlement status and reconciling payments. The listing says that all five happen through conversation with Claude, and it puts the benefit in two short phrases: "No dashboard switching, no API calls."

Three audiences are named. The listing states that Paytm Payment Gateway is built for merchants, developers and operations teams, and it calls Claude a "payments co-pilot" that works directly with the user's Paytm merchant account.

Paytm Payment Gateway provides 12 tools, and every tool name begins with the prefix `fetch_`. In the order that the listing gives them, they are:

1. `fetch_all_orders`
2. `fetch_payment_options`
3. `fetch_card_bin_details`
4. `fetch_order_status`
5. `fetch_payment_links`
6. `fetch_transactions_by_link_id`
7. `fetch_refund_status`
8. `fetch_refunds`
9. `fetch_subscription_status`
10. `fetch_order_by_transaction_id`
11. `fetch_settlement_orders`
12. `fetch_settlements_by_date`